**`SystemMessageContentBlock` in the Claude API Java SDK v3 (beta)**

`BetaSystemMessageParam.Content.SystemMessageContentBlock` is the block type of a beta system message in Java SDK v3 (API version `2026-10-21`). It offers `ofText`, `ofToolAddition`, and `ofToolRemoval`. Non-beta system messages have their own content class as well, `SystemMessageParam.Content`, which is what `addSystemMessage` now takes. Its blocks are `TextBlockParam` objects, not `ContentBlockParam`, so a text block is passed directly:

```java
builder.addSystemMessageOfBlocks(List.of(textBlock));
```